At a large manufacturer, the director of IT risk wants AI-assisted security across several programs but lacks the staff to plan the rollout, so he is looking for outside help. Anthropic's announcement of the Claude Security public beta names five services partners: Accenture, BCG, Deloitte, Infosys, and PwC. According to Anthropic, these firms are working alongside enterprise security organizations to deploy Claude-integrated security solutions for three kinds of programs: vulnerability management, secure code review, and incident response. They differ from Anthropic's technology partners, such as CrowdStrike and Wiz, which are embedding Claude Opus 4.7 into their own security platforms. For an organization in the director's position, Anthropic describes the services route as having a services team guide the rollout.